A freelance developer building a tutoring site has already decided that lessons will run as live Zoom calls inside the page. Now she needs the working detail: how the join happens, how authentication fits in, and what to do when students get stuck waiting to be admitted.

The partner-built Zoom plugin in Anthropic's GitHub repository anthropics/knowledge-work-plugins has a reference skill for this stage. It is named `build-zoom-meeting-sdk-app`, is invoked as `/build-zoom-meeting-sdk-app`, and lives at `partner-built/zoom-plugin/skills/meeting-sdk/SKILL.md`. It covers the Zoom Meeting SDK, which embeds the full Zoom meeting experience in an application. The skill is meant for use after routing to a meeting-embed workflow, when implementing real Zoom meeting joins, platform-specific SDK behavior, auth and join flows, waiting room issues, or meeting bot patterns.